`Listevent` and `Insertevent` are the Zoom Calendar API operations for listing the events on a specified calendar and inserting a new one; both use `/calendars/{calId}/events`. For a single event, the partner-built Zoom plugin's inventory in anthropics/knowledge-work-plugins lists `Getevent` to read it, `Patchevent` to update it and `Deleteevent` to delete it, each on the path that ends in `{eventId}`.

```
GET    /calendars/{calId}/events             Listevent
POST   /calendars/{calId}/events             Insertevent
GET    /calendars/{calId}/events/{eventId}   Getevent
PATCH  /calendars/{calId}/events/{eventId}   Patchevent
DELETE /calendars/{calId}/events/{eventId}   Deleteevent
```